A company with confidential or sensitive data should get written confirmation of whether an AI vendor can train on that data, because neither the vendor's reputation nor past dealings count as proof. That guidance comes from Anthropic's claude-for-legal repository on GitHub, where the `ai-governance-legal` plugin includes a skill named `vendor-ai-review`. In the skill's view, most people overlook the training-on-data clause, even though for such a company it is almost always the term that matters most.